**Indexing a large document with partial context in Python**

A document too big for Claude's context window can still be contextualized by building a smaller `context` string per chunk. One slice takes the first two chunks, and a second slice takes up to two chunks before position `i`. After `add_context` prepends Claude's snippet (using the course helpers `add_user_message`, `chat` and `text_from_message`), the retriever stores the text under `"content"`. This contextual retrieval loop, from Claude Academy's Vertex AI course, is tuned by `num_start_chunks` and `num_prev_chunks`.

```python
def add_context(text_chunk, source_text):
    prompt = f"""
Write a short and succinct snippet of text to situate this chunk within the
overall source document for the purposes of improving search retrieval of the chunk.

Here is the original source document:
<document>
{source_text}
</document>

Here is the chunk we want to situate within the whole document:
<chunk>
{text_chunk}
</chunk>

Answer only with the succinct context and nothing else.
"""

    messages = []
    add_user_message(messages, prompt)
    result = chat(messages)

    return text_from_message(result) + "\n" + text_chunk


# Add context to each chunk, then add to the retriever
num_start_chunks = 2
num_prev_chunks = 2

for i, chunk in enumerate(chunks):
    context_parts = []

    # Initial set of chunks from the start of the doc
    context_parts.extend(chunks[: min(num_start_chunks, len(chunks))])

    # Additional chunks ahead of the current chunk we're contextualizing
    start_idx = max(0, i - num_prev_chunks)
    context_parts.extend(chunks[start_idx:i])

    context = "\n".join(context_parts)

    contextualized_chunk = add_context(chunk, context)
    retriever.add_document({"content": contextualized_chunk})
```